**Do `allow_mcp_servers` and `allow_package_managers` replace my `allowed_hosts` list in Managed Agents, or stack on top of it?**

They stack. In a Claude Managed Agents (beta) cloud environment with `limited` networking, each boolean allows access in addition to the hosts you list. This Python call combines all three:

```python
environment = client.beta.environments.create(
    name="api-access",
    config={
        "type": "cloud",
        "networking": {
            "type": "limited",
            "allowed_hosts": ["api.example.com"],
            "allow_mcp_servers": True,
            "allow_package_managers": True,
        },
    },
)
```

The resulting sandbox can reach `api.example.com`, the MCP server endpoints configured on the agent, and a set of public package registries and code hosts. Both flags default to `false`, so leave off whichever one your agent has no use for.